`subagents.predefined_agents` is the roster of a coordinator agent in Claude Managed Agents multiagent sessions (beta): the list of agents it can delegate to. It holds up to 20 entries, and at most one may be `self`, the coordinator itself. Any rostered agent can be spawned many times. This Python SDK roster, using two previously created agents, has three entries:

```python
"predefined_agents": [reviewer.id, test_writer.id, {"type": "self"}]
```